**Could someone give me a copy-paste curl command to validate an external key? I'm not sure what to put in the request body.**

The body stays empty. To call the Claude API's Validate External Key endpoint (beta organization API), send a POST with `Content-Length: 0`:

```bash
curl https://api.anthropic.com/v1/organizations/external_keys/$EXTERNAL_KEY_ID/validate \
    -X POST \
    -H 'Content-Length: 0' \
    -H 'anthropic-version: 2026-10-21' \
    -H "Authorization: Bearer $ANTHROPIC_API_KEY"
```

Set `EXTERNAL_KEY_ID` to the ID of the External Key and `ANTHROPIC_API_KEY` to your Anthropic API key, which is sent as a bearer token in the `Authorization` header. Anthropic runs an encrypt/decrypt roundtrip against your KMS (key management service) key, waits up to 30 seconds, and returns a `status` of `success` or `failure`.